At a mid-sized company, only the developers use an AI tool, and the head of IT is curious how such tools come to reach the other departments. Anthropic's case study on Impel, an AI vendor to automotive dealers and OEMs, traces one path. The push beyond engineering started when Impel's engineers shared what they had been building with Claude Code. "We realized that these powerful capabilities had applications far beyond just product development," said Chief of Staff Benjy Kest. He also described what Impel required of a provider: "As a company trusted by thousands of automotive dealers, we needed powerful models without compromising company or customer data, and our InfoSec and Legal teams were particularly impressed with Anthropic." Impel now runs 400-plus Claude Enterprise seats across knowledge work and engineering, in a company of nearly 500 employees.